**Q: I'm new to administering Claude Desktop on 3P. We added an MCP server for everyone, but I'd like some of its tools to run freely and others to be off limits. Is it all or nothing per server?**

You can decide tool by tool. Each entry in the `managedMcpServers` key of the managed configuration can carry a `toolPolicy`, which sets an approval state for each tool. Key it by the tool's name as the server lists it, and use `"allow"`, `"ask"` or `"blocked"`. With example tool names:

```json
"toolPolicy": {
  "search_tickets": "allow",
  "update_ticket": "ask",
  "delete_ticket": "blocked"
}
```

Broadly, `"allow"` skips the approval prompt in tasks (with exceptions, and not in local or SSH Code sessions), `"ask"` requires approval for every call Claude makes, and `"blocked"` removes the tool from Claude's session.